**Q: Is prompt caching a marginal saving, or worth an engineer's week? I assumed it shaved a few percent off Claude API agent costs.**

It's far from marginal. In Anthropic's published measurements, prompt caching was the largest single cost lever on every model and every benchmark tested, and at high hit rates it cut the cost of agent loops several-fold.

The reason is how agents bill. Each turn resends the system prompt, tool definitions and all prior turns, so a 40-turn task sends its first turn 40 times. Caching leaves the resending in place but reprices already-cached content to the model's cache-read rate, a small fraction of base input that differs by model.

Treat "several-fold" as directional, not guaranteed. It depends on a high hit rate, so measure your own workload.